A developer at a logistics company has agents that reroute delayed freight, and their tool calls must run on the company's own servers. Before writing the service, she asks whether the ready-made worker programs are finished for some models and experimental for others, hoping to pick the model with the stable version.

No such split exists. In Claude Managed Agents, a self-hosted sandbox worker is a process on your infrastructure that claims queued sessions and runs their tool calls. The prebuilt workers, available through the `ant` CLI and the Python, TypeScript and Go SDKs, are in beta on every model. Choosing `claude-opus-5-6` over `claude-sonnet-5-6` or `claude-haiku-5-5` doesn't change that status. She can select a model on other grounds and plan for beta status either way, including the required `managed-agents-2026-04-01` beta header.